Andre wrote a script that reports test results to a running Claude Code session. It opens its connection first, runs a two-minute test suite and then writes the result. After a Claude Code update, the connection was already closed by the time the result was ready.

His script posts to the inbox socket used by cross-session messaging, the feature that lets sessions send messages to one another. Claude Code 2.1.243 (August 25, 2026) changed that socket to close connections that send no complete line within 30 seconds. A two-minute wait passes that limit, and a partial line does not count. Scripts posting to the socket should connect once their data is ready, so Andre reorders his steps: run the tests, build the message, then connect and send the complete line.